Suppose an engineering lead agent should hand reviews to a reviewer, hand tests to a test writer, spawn copies of itself, and use the reviewer in workflow runs for large jobs. Claude Managed Agents (beta) expresses all of that in one argument on the lead's definition: `multiagent`, of type `multiagent_20261001`. In the Python example below, `reviewer` and `test_writer` are previously created agents, and inline agents are switched off in both blocks.

```python
lead = client.beta.agents.create(
    name="Engineering lead",
    model="claude-opus-5-6",
    system="Make the change yourself, then delegate review and tests.",
    multiagent={"type": "multiagent_20261001",
                "subagents": {"type": "enabled", "predefined_agents": [reviewer.id, test_writer.id, {"type": "self"}],
                              "inline_agents": {"type": "disabled"}},
                "workflows": {"type": "enabled", "predefined_agents": [reviewer.id],
                              "inline_agents": {"type": "disabled"}}},
)
```